**Claude Tag: "This request needs usage credits that aren't available"**

"This request needs usage credits that aren't available and I couldn't finish this turn" is how Claude Tag, in a Slack thread, reports that the organization's usage credit balance can't cover the request. The turn stopped, but the session is still there. The fix belongs to an admin, the person who manages the organization's Claude account, who enables or purchases usage credits in claude.ai for the organization.